**One call per role: constructing a Claude API message object in Java v3**

Choosing a role in v3 of the Claude API Java SDK (API version `2026-10-21`) means choosing a method. The message type is a union of three per-role classes, its beta version `BetaMessageParam` mirrors it with `Beta`-prefixed class names, and neither `builder()` nor `toBuilder()` remains on it. References to `MessageParam.Content` change to `MessageContentParam`, now a top-level class. A user turn is built with `MessageParam.ofUser("Summarize this thread")`, and the factory methods for the other two roles are `ofAssistant` and `ofSystem`.